Henrik runs long Claude Code sessions with few interruptions, but he wants to say yes personally whenever Claude pulls in a skill supplied by a server he added as `docs`.

These are MCP skills, and an ask rule or the **Restrict to Always ask** option does what he wants. With either, Claude needs approval each time it loads a skill, including in auto, plan, and `bypassPermissions` modes. In the terminal, Henrik runs `/permissions` and adds this rule to `ask`, which requires Claude Code v2.1.331 or later:

```text
Skill(mcp__docs__*)
```

There is a gap to know about. When he types a skill's command at the prompt or sends it over Remote Control, the skill can load without approval. Adding the same rule to `deny` instead blocks the server's skills, including typed commands.